**Glossary: terms for a full context window on Claude Platform**

**Context window.** All the text that a Claude model can reference while it generates a response, the response included.

**Server-side compaction.** A beta feature of the Claude API that writes a summary of a conversation's earlier parts automatically, on the server. With it, a conversation can go on past the context window limit. It covers Claude 4.6 and later models and Claude Mythos Preview.

**Context editing.** A set of additional strategies for more specialized context management needs. The next two entries belong to it.

**Tool result clearing.** The context editing strategy aimed at agentic workflows. Old tool results are cleared out of the context.

**Thinking block clearing.** The context editing strategy that deals with thinking blocks remaining from previous turns. On models that keep previous thinking blocks, a block from a completed tool use cycle stays in context unless it is cleared this way.

**`model_context_window_exceeded`.** A value of `stop_reason` in an API response. It reports that the model was still generating when it arrived at the context window limit, and that output ended at that point. Claude 4.5 models and newer behave this way with no extra setup.

**`model-context-window-exceeded-2025-08-26`.** A beta header for models older than Claude 4.5. By default those models answer with a validation error when input tokens plus `max_tokens` add up to more than the window. With the header, the API accepts the request and reports `model_context_window_exceeded` if the limit is actually reached. Input that is too large on its own is still rejected with a 400 `invalid_request_error` on every model.